A legal technologist wants finished review results to appear in the deal team's shared folder and is tempted to let the component that writes the files upload them too.

In the `diligence-grid` template from Anthropic's anthropics/claude-for-legal repository, that component is `grid-writer`, the worker holding the `Write` tool. It produces three files:

```
./out/diligence-grid-<date>.csv
./out/diligence-grid-<date>_sources.csv
./out/diligence-grid-<date>-summary.md
```

The README advises wiring these outputs to a deal folder, Google Drive, an iManage workspace or a Box folder through the deploy pipeline. It says not to give `grid-writer` an MCP connector for uploading them. A handoff to the team's own upload step is cleaner and keeps the Write tier isolated, since `grid-writer` is defined with no connectors. The technologist should build the upload as a pipeline step that collects the files from `./out/`.